`/effort` and `/fast` became available in agent view with version 2.1.299 of Claude Code, Anthropic's agentic coding tool. Used there, the two commands set what new sessions start with. The release also changed what a bare command, one entered with nothing after it, does in that view: `/model`, `/effort` or `/fast` alone now opens a picker.